A spreadsheet-cleanup agent has added the same one-turn reminder after forty tool rounds. Building a usage dashboard, the developer adds up the text of all forty copies and gets an input estimate that doesn't match what the Claude API reports.

The reminders are turn-scoped system messages: `role: "system"` entries with `clear_at: "next_user_message"`, available in beta through the `mid-conversation-system-clear-at-2026-08-21` header. Each renders, meaning the model receives its text, only until a user message appears after it. From then on it is cleared.

Token counting follows what renders. A cleared message adds no input tokens to the response's usage, and none to a token count. Here, only the copy after the latest user message counts; the other thirty-nine contribute nothing. The dashboard should leave cleared copies out of its estimate, while the requests themselves keep sending those copies unchanged.